A technical writer automating her docs workflow has a file with settings on top and instructions underneath, and she needs a shell line that returns only the instructions.

The ralph-loop plugin for Claude Code faces the same need. Its state file, `.claude/ralph-loop.local.md`, has YAML frontmatter between two `---` lines, and the markdown body below is the next prompt. The hook script `hooks/stop-hook.sh` extracts that body with awk:

```bash
PROMPT_TEXT=$(awk '/^---$/{i++; next} i>=2' "$RALPH_STATE_FILE")
```

Each line that is exactly `---` adds one to the counter `i` and is skipped by `next`. Other lines print only when `i` has reached 2, so the output is the text after the second `---` line. For the plugin's sample state file, `PROMPT_TEXT` starts with "Fix all the linting errors in the project."